**Administrator's redo list after a self-hosted restore**

The redo list after a self-hosted Claude Managed Agents database restore goes beyond pausing agents again. An administrator repeats each forced stop, redoes other later changes such as revoking keys, archives every session that ended after the backup, and deletes once more each session that had been deleted. Then comes a copy job: save the `/workspace` files of the sessions just archived and of sessions newer than the backup, because those files are lost after sandboxes start.